A team building a bug-fixing bot has been copying source files into prompts by hand, because their agent has no view of the codebase. Claude Managed Agents (beta) can mount a GitHub repository into a session as a session resource, so the code appears at a chosen path. With the PHP SDK, they add a `github_repository` entry to `resources` when creating the session:

```php
$session = $client->beta->sessions->create(
    agent: $agent->id,
    environmentID: $environment->id,
    asyncTools: ['type' => 'enabled'],
    vaultIDs: [$vault->id],
    resources: [
        [
            'type' => 'github_repository',
            'url' => 'https://github.com/org/repo',
            'mount_path' => '/workspace/repo',
            'authorization_token' => 'ghp_your_github_token',
        ],
    ],
);
```

The `url` identifies the repository, `mount_path` sets where it is mounted, and `authorization_token` carries the GitHub token. The agent and environment already exist, and `vaultIDs` attaches the vault, a credential store that here holds the GitHub MCP credential.